**Q: We're on a Team plan. I ran `/team-onboarding` in Claude Code and saw no option to share with my team, but a coworker did get one. Why would it differ?**

Check how your session is signed in. Claude Code 2.1.333 (November 30, 2026) changed `/team-onboarding` on Team and Enterprise plans so that it offers team sharing only in a session on your claude.ai login. Being on the right plan is therefore not enough. If the session you ran the command in was not on your claude.ai login, team sharing is not offered there.

Start a Claude Code session on your claude.ai login and run `/team-onboarding` again. The same condition applies to Enterprise plans.